**I'm wiring Agent Skill testing into our release pipeline. What runs do I need, and what's the pass condition for production?**

Plan for two evaluation runs. The first is in isolation, with the candidate Skill alone. The second is coexistence testing, with the candidate loaded alongside your existing Skills. Before approving for production, verify three things: triggering accuracy (it activates for the right queries and stays inactive for unrelated ones), output quality (results are correct and useful), and the absence of regressions across your active Skill set. That last condition means a candidate that does its own job well still shouldn't be approved if it makes another Skill worse. Test on the models your organization uses, since Skill effectiveness varies by model.